# What Enterprise Frontier Safeguards is

Enterprise Frontier Safeguards (EFS) is a beta offering that gives eligible organizations Zero Data Retention (ZDR) when they use Claude's most capable models. Under EFS, Anthropic keeps no copy of prompts or responses. Sealed Safety Data is written to storage that the organization itself owns.

EFS has two components. The first is customer-owned storage. The second is review of Safety Cases, carried out by people who work at the customer's organization. Both are part of EFS.

Storage location also marks the boundary of the offering. A workspace on Anthropic-managed storage is outside EFS, since for such a workspace Anthropic holds encrypted copies of the prompts and responses.

The same test separates EFS from Enterprise Data Controls. The two differ mainly in the destination of Sealed Safety Data. EFS sends it to the customer's own storage, which is what makes EFS ZDR. A workspace with Enterprise Data Controls remains on Anthropic-managed storage. Such a workspace still has options on Claude Platform: the organization can use a customer-managed key and can switch off Anthropic Human Review, both of which add control over its data.

The EFS beta is offered under the organization's agreement with Anthropic. Examples of those terms are the Internal use only terms, the Commercial Terms of Service and the Service Specific Terms.

Model training is a separate question from retention. Anthropic does not train Claude models on enterprise data unless it has explicit permission.